A shopping list that Claude saves to Apple Notes on a Mac can be opened on the user's phone without any phone-side setup. Claude for Desktop does the reading of Messages threads and the writing of notes on the computer, and the phone simply keeps pace. One condition applies: the user's Messages and Notes must be syncing over iCloud.